**Windows profile read grant in srt: no write access**

In the Windows alpha of the Anthropic Sandbox Runtime (srt), the user-profile read grant gives the sandbox group read and execute rights on a list of directories in the user's profile. It adds no write access at all. A sandboxed command can still write only to the places that `filesystem.allowWrite` names. The sandboxed process also keeps its own values of `USERPROFILE`, `HOME`, `APPDATA`, `LOCALAPPDATA`, `TEMP` and `TMP`, and tools write their caches under those locations.